A Java developer who wants to upload files to the Claude API without sending a beta header should first check the SDK version: 2.56.0 is the minimum. From that release of the Anthropic Java SDK onward, file operations work with no beta header, because the Files API has left beta. The accessor that exposes those operations, such as upload, list and delete, is `client.files()`.